**Q: How do I get the employment-legal plugin to write up an investigation memo?**

Run `/employment-legal:investigation-memo`, or say "draft the memo" or "update the memo." Any of these triggers Mode 4 of the internal-investigation skill, which belongs to the employment-legal plugin in Anthropic's claude-for-legal GitHub repository. Mode 4 handles both jobs: producing a first draft when no memo exists and revising a memo that already does. You don't invoke the skill directly. It is a shared reference framework that commands such as `/investigation-memo` load. The plugin treats what it produces as a draft for attorney review, not a legal conclusion.